`shared/contracts/supplier-caused-flag.md` is a contract file in Anthropic's Claude for Manufacturing plugin. The `supplier-escape-to-alternate-source` skill lists it among its reference files and describes it as "The only cross-area handoff in the plugin." The flag is raised by `root-cause-capa` when root cause is established against a supplier, and `supplier-quote-request` checks the flag's `approval_state` before acting on it.